**`features.annotations` and `masking.selectors`**

`features.annotations` and `masking.selectors` are config options of the Zoom Cobrowse SDK, as listed in the Cobrowse SDK API reference of the partner-built Zoom plugin in Anthropic's `knowledge-work-plugins` repository. The first is a boolean that enables annotations. The second is an array whose entries are CSS selectors to mask. Both belong to the `config` object given to the SDK's constructor:

```javascript
const cobrowse = new ZoomCobrowse(config);
```